Snowflake CoCo is a coding assistant powered by Claude and built for a customer's Snowflake environment. Snowflake's listing on the Claude Marketplace calls it schema-aware and presents it under the heading of AI-assisted development. The tasks the listing assigns to CoCo are writing, debugging and deploying data pipelines and applications. It is one of three Snowflake products that Claude powers, alongside Snowflake CoWork and Cortex Agents.